# The short form and the real form: four places where Claude API Java code takes the longer route

Developers who guess at the Anthropic Java SDK tend to write the shortest plausible call. In four places the working code has more steps.

**A trigger for context editing.** Context editing is beta and runs on `client.beta().messages()`. The request passes a `BetaContextManagementConfig` to `.contextManagement(...)`, and the edit strategy is `BetaClearToolUses20250919Edit` or `BetaClearThinking20251015Edit`. The guess is `.inputTokensTrigger(N)` on the edit builder, and that method does not exist. Construct a `BetaInputTokensTrigger` on its own, then give it to the edit's builder. Running `javap` on the edit and trigger classes shows the exact setter names.

**Typed arguments of a tool call.** `.input(MyInput.class)` is real, but it belongs to the beta class `BetaToolUseBlock`. On the non-beta `ToolUseBlock`, the route is `._input().convert(...)`.

**An empty previous message.** Cache diagnostics, a non-beta feature, takes the id of the preceding message. The opening turn has none, and `previousMessageId(null)` is an ambiguous call. A cast settles it:

```java
.diagnostics(DiagnosticsParam.builder().previousMessageId((String) null).build())
```

**The id of a generated file.** In a non-beta response, `.fileId()` lies three steps below the block. Start at `block.bashCodeExecutionToolResult()`, call `r.content().bashCodeExecutionResultBlock()` on that result `r`, and then call `.content()` to reach the entries that expose `.fileId()`. A complete search also covers `block.codeExecutionToolResult()`. Agent Skills output is then retrieved with `client.files().download(fileId)`.